**I keep a list of "fatal for scripts" errors for our primary thread, and it includes rejected files and `model_request_failed_error`. Correct?**

Both entries are misplaced. On the primary thread of a Claude Managed Agents (beta) session with async tools, an error about an image, a document, a URL, or a file is a stop. So are the two documented causes of `model_request_failed_error`, because each is an `exhausted` error from a model request (a `session.error` event whose `retry_status` has the type `exhausted`).

At that kind of stop, scripts stay open, new calls can run, and your next message leaves the scripts open. Keep the rejected-file entry for subagent threads only: there, an `exhausted` error over content that the Messages API can't accept does end the scripts and close their calls.